Jonas deploys the MCP Inspector with Docker Compose and keeps its credentials file on a mounted volume. He wants that file encrypted, and his setup already delivers passwords to containers as mounted files.

`MCP_INSPECTOR_SECRET_KEY_FILE` fits this. It holds the path of a file containing the passphrase that encrypts the MCP Inspector's file secret store. It is the preferred way to supply the passphrase and suits Docker and Compose secrets. Trailing line breaks are removed, so a final newline left by an editor does not become part of the passphrase.

```bash
MCP_INSPECTOR_SECRET_KEY_FILE=/path/to/inspector_key mcp-inspector --web
```

If the file is missing, unreadable or empty, the store refuses to read or write, so Jonas checks the mount and its permissions. He also leaves `MCP_INSPECTOR_SECRET_KEY` unset, because setting it non-blank alongside the key file is an error.